**The File uploads to connectors setting**

**File uploads to connectors** is an organization setting at **Organization settings > Connectors** (https://claude.ai/admin-settings/connectors). On Team and Enterprise plans, an Owner must turn it on before Claude Code's beta file transfers can send files from your computer to claude.ai connectors. Some organizations can't use file transfers, which is the thing to check if the Owner can't enable it. The setting can't block uploads to Google Drive, Gmail or Microsoft 365.